**Worked Example: From Search to Application with the ZipRecruiter Plugin for Claude**

The listing for the ZipRecruiter plugin for Claude offers three sample prompts. Read in order, they show what a user can ask for when searching and what happens when it is time to apply.

**Prompt 1: "Find part time warehouse jobs near me"**

This request combines a kind of work (warehouse), a schedule (part time) and a location (near the user). The plugin searches by job title or location, including jobs close to the user, and part time or full time is one of the ways it narrows results.

**Prompt 2: "Find remote customer service jobs that pay at least $20 an hour"**

Two other filters appear here. "Remote" corresponds to the remote or work from home option, and "at least $20 an hour" corresponds to salary. Besides these, the plugin can also narrow results by distance and by date posted.

**Prompt 3: "Apply to the second job"**

The last prompt moves from searching to applying, and it identifies the job by its position instead of its title. An application draws on a resume and contact info, which can come from either of two places. Claude can use what is already on the user's ZipRecruiter profile, or the user can add these items in the conversation. If the job comes with screening questions, Claude walks the user through them.